# Managing Claude Code from the Enterprise Admin Console

An organization that runs Claude Desktop in a third-party (3P) setup, where model requests go to its own chosen provider or gateway, can use the Enterprise Admin Console to administer Claude Code as well. This covers Claude Code in the terminal and in VS Code. Each developer signs in to the organization from Claude Code. While that sign-in lasts, Claude Code applies the console's values as managed settings and sends its model requests to the provider or gateway saved on the console's **Connection** page.

The practical gain is that `managed-settings.json` no longer has to be deployed. An administrator moves most of that file's settings into the console and removes the file from developers' computers. From then on, the settings arrive with the sign-in.

## Three layers of settings

Claude Code can draw settings from three places. From weakest to strongest, they are:

1. The developer's own settings files.
2. The console settings, delivered when the developer signs in to the organization. A developer's own files can't override them.
3. The computer's Claude Code managed settings, meaning the Claude Code settings that the organization deploys to the machine itself.

## The sign-in is voluntary

The middle layer exists only for developers who choose to sign in. Someone who skips the sign-in, or who signs in with other credentials, gets none of the console settings in either the terminal or VS Code. The console has no way to make the sign-in mandatory. A small managed settings file on the developer's computer can require it, at a cost: that file also stops Claude Desktop from working on the same computer.